**Q: I'm still tweaking my Claude Code verification chain, but the sooner it gates every pull request the better, isn't it?**

Delba de Oliveira of the Claude Code team advises the opposite. Her July 22, 2026 article says to hold off on PR-wide gates while the chain is still in flux, because every adjustment becomes a team-visible event. A chain is a sequence in which one skill calls another at its end, and it should first be solid for your own changes. After that, the same procedure can run on every PR. A teammate's change then passes the same gates yours did, with the same skills, rubrics and standards, whether or not they remembered to invoke the chain.